To keep requests small, Farah, who maintains a hotel's front-desk assistant, planned to send Claude on Amazon Bedrock only the output of her clock function after running it, with none of the earlier messages.

Tool use with Claude on Bedrock follows a conversation pattern that requires the complete message history, so the follow-up request must carry everything. For a guest asking the time, Farah's server sends three messages in order:

1. The original user message, "What time is it?"
2. The assistant's message, with both its Text part and its `toolUse` part (the structured request naming the tool and its arguments).
3. A user message containing the ToolResult part, which holds the function's output.

The ToolResult goes in a message with the user role. Farah therefore appends each message to one running list and sends the whole list again.